**I'm building the most restrictive Claude Desktop on 3P setup. Which switches does the Locked down example turn on and off?**

The Locked down security profile for Claude Desktop on third-party (3P), an example for air-gapped or maximally restricted environments, sets `deploymentMode` to `3p`.

These keys are `true`: `disableDeploymentModeChooser`, `disableEssentialTelemetry`, `disableNonessentialTelemetry`, `disableNonessentialServices` and `disableAutoUpdates`.

These keys are `false`: `modelCatalogEnabled`, `isLocalDevMcpEnabled`, `isDesktopExtensionEnabled`, `skillCreationEnabled`, `userPluginMarketplacesEnabled`, `userPluginUploadsEnabled` and `scheduledTasksEnabled`.

The profile also sets `disabledBuiltinTools`, `allowedEgressHosts`, `allowedWorkspaceFolders` and `otlpEndpoint`, which take lists or an endpoint. It is not a built-in preset, so you adjust it for your environment and add your cloud's inference-provider keys.